**`max_tokens`, `server_timeout` and `pause_turn` in a Python `match`**

`"max_tokens"`, `"server_timeout"` and `"pause_turn"` are the `stop_details.type` values at which Python code looks for a resumption token in Resumable Messages (Claude API, beta). The code first confirms that `paused.stop_details` exists, where `paused` is the final message of the stream. On a match it reads `details.resumption`. The resuming request goes out only when that value is present and its type is `"available"`.

```python
resumption = None
if details := paused.stop_details:
    match details.type:
        case "max_tokens" | "server_timeout" | "pause_turn":
            resumption = details.resumption

if resumption and resumption.type == "available":
    ...  # send the resuming request
```